Onboarding pain is the risk that Anthropic's Engineering plugin connects to three problems: runbooks that are missing, READMEs that are outdated, and tribal knowledge. The connection is made in the plugin's `tech-debt` skill, defined in `engineering/skills/tech-debt/SKILL.md` in the anthropics/knowledge-work-plugins GitHub repository. That skill has six categories of technical debt, and it places these three problems in the one called documentation debt.